Recent commits and pull requests, changes in ticket status, team discussions and decisions, and the state of builds and deploys can all feed a daily standup update, provided the matching tools are connected. They come from source control, a project tracker, chat and CI/CD respectively. Anthropic's Engineering plugin, found in the `anthropics/knowledge-work-plugins` repository, uses the word "supercharged" for this connected mode of its `/standup` skill.